After fixing a broken collector, on-call engineer Viktor switches his organization's Claude span export back on. The response still lists the error from before the fix, and he wonders whether the restart failed.

Turning deliveries back on is done by updating the telemetry destination, the OTLP/HTTP endpoint that receives the spans, through the Claude API's `POST /v1/organizations/telemetry_destinations/{destination_id}` with this body:

```json
{"state": {"type": "enabled"}}
```

This starts deliveries to the destination again, but it doesn't reset `delivery_health`. An old entry there is therefore no sign that enabling failed. Viktor can confirm the change in the response's `state`, and he can look at `last_error_at` and `last_success_at` under `delivery_health.traces` to see when the error and the last success were recorded. Spans produced while the destination was disabled aren't delivered after it is enabled again.